A Kubernetes administrator is asked to grant access so a scientist's Claude Code session can run binder design steps, and he wants to know how little access will do. The cluster guide for Binder Gauntlet, in Anthropic's anthropics/life-sciences repository, describes a least-privilege setup. The session uses an identity scoped to one namespace, able to manage Jobs, Pods and PersistentVolumeClaims there, read `pods/log` and use `pods/exec`. It has no node access. No pod receives a service-account token, which every Job ensures with this setting:

```yaml
automountServiceAccountToken: false
```

No secrets are mounted either, and the guide's reason is simply that no step needs one. It advises checking the namespace Role against the cluster's admission policies, since some sites also require quotas, priority classes or pod-security labels.